**Q: How does Jane Street sum up, in its own words, what Claude agents have done for it?**

Anthropic's case study on Jane Street, "Frontier intelligence a trading firm can trust," closes with this quote: "We've always had more ideas than we've had the bandwidth to execute on. Agents like Claude have dramatically improved our velocity, multiplying the impact each person can have." The quote names the capacity to execute, not a shortage of ideas, as the trading firm's long-standing limit. It credits agents like Claude with raising the firm's speed and increasing what each person can accomplish.